A supply teacher moves between schools and may cover a class of young children on Monday and a secondary group on Thursday, often in different subjects. He wonders whether one source of curriculum material inside Claude could span that range.

With the Oak National Academy connector connected, Claude can draw on thousands of sequenced curricula and teaching resources across 17 subjects and Key Stages 1 to 4, the phases over which Oak's content for England's national curriculum is planned. He adds the connector through "Add to Claude" on its Claude marketplace listing.

One caution applies. The listing says: "Claude can draw on Oak's content, but will not always do this." He therefore should not assume that every answer in a connected conversation rests on Oak material, whichever subject or Key Stage he asks about.